**Edit** in Claude Science's molecule viewer lets a user draw changes on a molecule, on a computer. The user asks Claude for a molecule file, opens it, selects **Edit** and draws, then selects **Done** and **Save** so that Claude saves the edit. Shared chats follow a different final step: there, **Done** adds the drawing to the user's message, and the user asks Claude to save it.